While reviewing the #vendor-intake channel's page in the Claude Tag admin settings, Kwame spots a set of access that was added to the channel by mistake. He would like to take it off right there without hunting through another tab.

He can, provided the bundle (the set of access) was added to that place directly. It doesn't matter whether it was added from the bundle's page or from the channel's page. On the workspace's or channel's own page, under **Claude's access**, Kwame opens the bundle's row menu and selects **Remove from** followed by the place's name, which here is the channel. The bundle comes off at once.

Bundles on the workspace or on **Slack** still apply in the channel afterward, and a thread already running keeps the skills, plugins, and custom instructions it began with.